Two agents on one coordinator's roster (the agents it can delegate to) cannot share a name in a Claude Managed Agents multiagent session, a beta feature; uniqueness is required across the whole list. The word `self` should also be avoided as an agent's name. To let the coordinator spawn copies of itself, add the entry `{"type": "self"}`, which is presented to the coordinator under the coordinator's own name. In Python SDK form, with `reviewer` a previously created agent:

```python
"predefined_agents": [reviewer.id, {"type": "self"}]
```